**`gateway_url`, `gcp_project_id`, and `gcp_region` with the `vertex` format**

`gateway_url` is the address of the LLM gateway that the Claude for M365 Office add-ins call. When `gateway_api_format` is `vertex`, this URL must include the API-version segment, which is the `/v1` in this example:

```
gateway_api_format: vertex
gateway_url: https://litellm.example.com/vertex_ai/v1
```

Two more settings are required with this format: `gcp_project_id` and `gcp_region`. The add-in uses them to build the Vertex AI request path.